A developer looking for Zoom Meeting SDK material on Android has two addresses to consult: https://marketplacefront.zoom.us/sdk/meeting/android/index.html for the API reference and https://developers.zoom.us/docs/meeting-sdk/android/ for the docs. Both links are given as the sources of the Android Reference Map. That document ships inside the Zoom plugin, a Claude plugin built by a partner and kept in the anthropics/knowledge-work-plugins repository on GitHub, whose job is to help plan, build and debug Zoom integrations.